Lucía, a contract developer, has joined a logistics firm's Claude organization on a Team plan. She wants to plug in the warehouse-inventory server she just deployed, but she can't add it herself and assumes her account is broken.

The account is probably fine. Her server speaks MCP (Model Context Protocol), and the way to try it in Claude is to add it as a custom connector, using its URL. The starting point is the Connectors directory at https://claude.ai/customize/connectors. On Team and Enterprise plans, however, an Owner adds the custom connector for the organization, so a developer who can't add one has to ask an Owner. Lucía sends her server's URL to one of the firm's Owners and asks them to add it as a custom connector. Once it is added, she can go on to test her inventory tools in Claude.